Before tailoring his team's Sales plugin in Claude, Marcus began drafting a long inventory of every system his reps touch, assuming he would have to spell it all out up front.

The customize session, started with Edit with Claude from the plugin's menu, does much of that discovery itself. Claude looks through connected tools such as Slack, email, and Drive for signs of which systems the team uses. It then asks questions to confirm what it found and fill in what it couldn't. The questions depend on the plugin and on what's already in the workspace, so Marcus can treat the session as a conversation, answering what's asked and adding anything else about how his team works.

Once he answers, Claude rewrites the plugin's skills (its workflow instructions) to reference those tools, adds the matching connectors, and packages the result for him to save.